**`Join()` came back with `SDKERR_SUCCESS` in my Zoom Windows Meeting SDK app. So am I in?**

Not yet. A successful return from `Join()` does not put the app in the meeting at that moment. The Zoom plugin's Windows Meeting SDK guide has the app wait for the meeting service's listener, an `IMeetingServiceEvent`, to receive `onMeetingStatusChanged(MeetingStatus status, int iResult)` with the status `MEETING_STATUS_INMEETING`. Right after a successful call, its example prints "Join() called, waiting for MEETING_STATUS_INMEETING...". Only when that status arrives does the example set its `g_inMeeting` flag to true.